**`ce-plugins-2026-09-01` and string comparisons on `reason`**

`ce-plugins-2026-09-01` is a beta that a Plugins API request can send. With it, the `reason` values of an `errored` content scan come back with hyphens where they otherwise have underscores, so `scan_invalid_archive` reads `scan-invalid-archive`. Match the spelling to the request, as this Python example does:

```python
def archive_refused(reason, sends_beta):
    expected = "scan-invalid-archive" if sends_beta else "scan_invalid_archive"
    return reason == expected
```

`scan_did_not_finish` and `scan_unavailable` change in the same way under the beta.